A `ready_idle_sessions` metric stuck at `0` on a Claude Code self-hosted runner can come from a wrapper script that assembles its own environment for the session's Claude Code child process. The child has to announce that a session finished loading and has nothing to run, and the runner asks for that report by setting one variable to `1`. That variable is `CLAUDE_RUNNER_REPORT_READY_IDLE`, so the wrapper needs to pass it along. Runner and child must each be on v2.1.337 or later. Self-hosted environments, which run cloud sessions on your own infrastructure, are in public beta on Team and Enterprise plans.